Postponing a system prompt or `tools` edit until a natural break lowers its cache cost, yet the request may still fail. Anthropic observed 400 errors on Claude Fable 5.2 and Claude Opus 5.5 when edited requests included earlier thinking blocks, and the errors came even on the request directly after a token-threshold compaction. Moving the new instructions or tool changes into `messages`, on platforms that support it, is the recommended path. The Claude API behavior behind the rejection, present on some models, is the prefix check.